**Moving a generated legal reply into email**

Once a reply to a legal inquiry has been written, the user may want it as an email. When email is connected through MCP, Claude is to propose creating a draft message that holds the response; the instruction applies only where that connection exists. It comes from the notes of the `/legal-response` skill in Anthropic's Legal Productivity Plugin, found in the anthropics/knowledge-work-plugins repository on GitHub.